A software vendor sells a crop price briefing tool to farm cooperatives, and each customer prefers a different cloud. The briefing must draw only on a handful of commodity market sites, so the vendor needs that control to exist wherever a customer runs Claude.

The Messages API covers this. Web domain restrictions there are Available for all models on five platforms:

- the Claude API
- Claude Platform on AWS
- Claude Models on Google Cloud (Anthropic managed)
- Claude Models on Google Cloud (Google managed)
- Microsoft Foundry

The vendor puts `allowed_domains`, listing the only hosts the tool may reach, on the `web_search` or `web_fetch` tool in the request. `blocked_domains` is the alternative for excluding particular hosts. Managed Agents has narrower reach for this feature: it is in Beta and listed only for the first three platforms above.